**Choosing a Claude model that can reason before answering**

A developer who needs a model to work through a problem first can choose from five families on Claude Platform.

- Fable: `claude-fable-5-2`, `claude-fable-5-1`, `claude-fable-5`
- Mythos: `claude-mythos-5-2`, `claude-mythos-5-1`, `claude-mythos-5`, `claude-mythos-preview`
- Opus: `claude-opus-5-6`, `claude-opus-5-5`, `claude-opus-5`, `claude-opus-4-8`, `claude-opus-4-7`, `claude-opus-4-6`, `claude-opus-4-5-20251101`
- Sonnet: `claude-sonnet-5-6`, `claude-sonnet-5-5`, `claude-sonnet-5`, `claude-sonnet-4-6`
- Haiku: `claude-haiku-5-5`, `claude-haiku-4-5-20251001`

Every model listed supports the feature called thinking.